**Q: Beginner question: I see `low`, `medium`, `high` and `xhigh` mentioned for Claude Fable 5. What are they, and which jobs suit each?**

They are effort levels. On Claude Fable 5, effort is the primary control for trading intelligence, latency and cost against one another. Match the level to the workload:

- `low` or `medium` suits routine work.
- `high` is the level to use as your default for most tasks.
- `xhigh` is for the most capability-sensitive workloads, where the result depends most on how capable the model is.

A practical approach is to put most jobs on `high`, move the routine ones down, and raise only the most demanding ones to `xhigh`.